Passing `workspace_id` to `ant profile set` changes the profile config of the Claude Platform `ant` CLI and nothing more. The target workspace gets recorded, while credentials issued before the change remain bound where they were. A token for the new workspace is minted only when `ant auth login` runs again under that profile, the named sign-in that was edited.

```bash
ant profile set workspace_id wrkspc_01... --profile analytics
ant auth login --profile analytics
```